**What exactly is the Theme Examples plugin for Claude?**

Theme Examples is a plugin listed in the Claude marketplace, and it is offered as an example plugin to read, copy and change. Its visible effect is on the Claude desktop app, where it provides thirty-eight animated backdrops that sit behind the chat, with frosted-glass panels. So it has two uses. You can add it to Claude and use the backdrops as they come, or you can treat it as a sample, reading how it is put together and then copying and changing it.